**Is there a Claude plugin that can help with legal matters, or is the marketplace all developer tools?**

The Claude plugin marketplace lists a LegalZoom plugin aimed at legal help. Its listing describes it as AI-powered legal assistance for business and personal needs, and it pairs two things: contract review performed by AI, and consultation with an attorney. The review side analyzes an agreement and points out risks, while the consultation side puts you in touch with LegalZoom's network of licensed attorneys. The listing states that the AI-generated analysis does not constitute legal advice, and reaching an attorney through the plugin's attorney-assist skill requires a LegalZoom Business Attorney Plan.